**Does ncr-writeup close out NCRs on its own once it thinks they're resolved?**

No. In the ncr-writeup skill of Anthropic's Claude for Manufacturing plugin, closing a nonconformance report (NCR) is the user's decision. The skill keeps the site's Quality Register of open NCRs up to date, and it writes each register row with this key, combining the site and the NCR reference:

```
<site>_<ncr_ref>
```

When you tell it to close one, with a request such as "close NCR-2026-0141," the skill sets that row closed and republishes the register.